`../ios/references/ios-reference-map.md` is the file that the Zoom plugin's iOS Meeting SDK pointers page names for confirming the current API surface of the iOS Zoom Meeting SDK. The page, part of the partner-built Zoom plugin in Anthropic's knowledge-work-plugins repository, says to check this map before assuming that a wrapper or a sample matches what the iOS SDK offers.